**Configure on the Claude Console Programs page**

**Configure**, when shown on the Claude Console's Programs page (platform.claude.com/settings/programs), signals that a Claude Platform company has access after accepting the Enterprise Frontier Safeguards (EFS) terms. Those terms are accepted in the Verification Portal and cover both EFS, which is in beta, and Enterprise Data Controls. The label confirms access; turning EFS on also requires setting up a workspace.